Spotify's plugin for Claude accepts requests for songs, artists, albums or playlists, and the user can then play them in Spotify. According to its marketplace listing on claude.com, someone who wants music for a run, a study session or a party only has to ask, and Spotify places matching songs, artists or playlists into the conversation.